With ten minutes before a meeting, a deputy counsel who has just finished setting up his litigation plugin wants to try one thing without typing out case details.

The cold-start-interview skill of the litigation-legal plugin (GitHub repository anthropics/claude-for-legal) recommends a first command for this moment. After writing the practice profile and listing what the plugin can do, Claude suggests:

```
/portfolio-status
```

The skill gives two reasons: the command "shows you at a glance where the portfolio sits, and it's zero-input to try." It rolls up risk distribution, upcoming deadlines and stale matters across the active portfolio, and appears in the plugin's list as `/litigation-legal:portfolio-status`. As an alternative, Claude invites him to say what is on his plate so it can pick a command for him.